Suppose disposal 12345 in TRES Finance should take 1.5 units from acquisition lot 67890 first and then 0.5 from lot 67891. The outflow goes in `subTransactionId`. Each lot gets a rule: `disposedLotSubTransactionId` names the inflow sub-transaction serving as the cost lot, `amount` sets the quantity disposed from it, and `priority` fixes the processing order starting from 1. The tres-cost-basis skill of the TRES Finance plugin for Claude Code passes these variables to `setSpecIdRules`.

```json
{
  "subTransactionId": "12345",
  "specIdRules": [
    {
      "disposedLotSubTransactionId": "67890",
      "amount": 1.5,
      "priority": 1
    },
    {
      "disposedLotSubTransactionId": "67891",
      "amount": 0.5,
      "priority": 2
    }
  ]
}
```